Printing Claude's answer from a Message Batch in Ruby takes one step beyond confirming that the result type is `:succeeded`, because the message holds a list of content blocks. Select the blocks whose type is the Symbol `:text`, take their text and join it, all starting from `result.message.content`. Showing `stop_reason` next to the text reveals a refused or cut-off reply. This code uses the Claude API Ruby SDK.

```ruby
result = entry.result
if result.type == :succeeded
  text = result.message.content.filter_map { |block| block.text if block.type == :text }.join
  puts "#{result.message.stop_reason}: #{text}"
end
```